The night before her session, Claire, a developer advocate, ran her new workshop agent once, saw reasonable output, and is tempted to call it done.

One run isn't the test that Anthropic's agent-sdk-workshop repository asks of a new breakout, its term for an agent built around one use case. Claire starts it:

```bash
./workshop breakout my-agent
```

She then runs every test prompt from the breakout's README and confirms that the starting config in `config.py` works. Next she plays attendee, following her own "what to tinker with" suggestions, such as adding a sub-agent or changing the prompt, to see whether the results get better. If she can't improve on the starting config herself, attendees won't manage it either. She keeps iterating until a clear path leads from "okay output" to "good output."